Keeping old messages for the sake of an unfinished async tool call need not undo the token savings of a summary in the Claude API. Under beta threshold compaction, the retained messages add just two items to input tokens: the running call and its most recent result, both of which still reach Claude. That reduced count holds only if the `compaction` block after those messages has a summary. Summary or not, retaining the messages lets the call go on accepting further `tool_result` blocks.